There is no undo for one Claude API configuration, and it cannot be confined to part of an organization. Once it is enabled, no administrator can switch it off, and its enforcement covers the entire organization. That configuration is HIPAA readiness, Anthropic's arrangement for organizations that handle protected health information (PHI). If your team will still need general-purpose access to the Claude API, put that work in its own organization and reserve the HIPAA-enabled one for workloads that require it.